One kind of Claude API workspace must never receive protected health information (PHI), meaning individually identifiable health information: a workspace that uses Enterprise Frontier Safeguards (EFS). The reason lies in eligibility. Anthropic does not treat EFS as a HIPAA-eligible service, and the Business Associate Agreement (BAA) behind HIPAA readiness leaves it out. For an organization that handles PHI, HIPAA readiness is the data handling arrangement to use.